An object holding a temperature and a condition should be serialized before a tool hands it back to Claude, and a computed number should be converted too. In Python the conversions look like this:

```python
return json.dumps({"temperature": "20°C", "condition": "Sunny"})  # object
return str(a + b)  # number
```

TypeScript has matching calls:

```typescript
return JSON.stringify({ temperature: "20°C", condition: "Sunny" }); // object
return String(input.a + input.b); // number
```

Encoding structured data as a string first is the rule for tools executed by the tool runner, the beta feature of Anthropic's SDKs that automates the tool-use loop.